**Q: Someone told me StudyFetch saw positive feedback rise 42% after adding Claude with tools. Is that a real figure?**

It is the figure StudyFetch reported. Ryan Trattner, CTO and Co-Founder of the AI-native learning platform, was quoted in Anthropic's May 30, 2024 announcement of tool use, which lets Claude interact with external tools and APIs. He said: "Since implementing Claude with tool use, we've observed a 42% increase in positive human feedback." Trattner also said that Claude with tool use powered StudyFetch's live voice-enabled AI tutoring sessions, and that the company integrated tools into its platform "within just a few days." He called it accurate and cost-effective.